**Does an MCP resource function need to build a JSON string?**

No manual conversion step is required when a resource on a Python Model Context Protocol (MCP) server sends structured data to a client. The function behind the resource, which is a read-only endpoint, can end with a plain value such as a list of document IDs:

```python
@mcp.resource("docs://documents", mime_type="application/json")
def list_docs() -> list[str]:
    return list(docs.keys())
```

Turning that list into its serialized form is handled by the MCP Python SDK, which does so automatically for whatever the function returns.